**Swapping out a first running result once the job is done**

A first running result is the initial `running` answer to an async tool call on the Claude API. If Claude's response to it was left out of `messages` and the job has since finished, the final result replaces that block outright, with the job ID or other identifier retained. A combined block is accepted, but its claim that work is ongoing can make Claude call `wait` and skip reporting the outcome.

```json
{
  "role": "user",
  "content": [
    {
      "type": "tool_result",
      "tool_use_id": "toolu_01",
      "content": "Job 12: 227 passed, 1 failed: test_login"
    }
  ]
}
```